Claude Opus 5.6 is priced the same as Claude Opus 5.5, and Messages API settings for thinking and tool choice carry over from the older model. A migration from `claude-opus-5-5` to `claude-opus-5-6` begins with two checks. The first is the data retention requirement of Claude Opus 5.6, and the second is whether the code edits earlier turns of a conversation.